Pairwise preference, MOS, CMOS and human-vs-AI detection are four formats in which paid human listeners can judge text-to-speech audio blind, with confidence intervals attached to the results. MOS is short for mean opinion score and CMOS for comparative mean opinion score. These four are the options named in the Claude marketplace listing for the plugin Woodstitch — Human TTS & Voice AI Evals.